**Incident review: sandboxes that quit seconds after launch**

*System.* A hypothetical team runs Claude Managed Agents (beta, header `managed-agents-2026-04-01`) in a self-hosted environment. A TypeScript dispatcher uses `new WorkPoller()`, the SDK helper that claims work items from the environment's queue. For each item it starts a container whose entrypoint is `ant beta:worker run`, the CLI command that handles one claimed session, and then it takes the next item.

*Symptom.* The containers started, and their workers finished with the sessions before the agents' tasks were done.

*Cause.* The dispatcher never set `autoStop`. That option defaults to `true`, which makes the poller post a stop signal for a work item once the loop body finishes with it. Here the loop body ended as soon as the container was launched. A worker finishes with a session when the session's work item is stopped, so the early signal cut the work short.

*Fix.* The team set `autoStop` to `false`. A loop that launches a sandbox and moves on must leave the stop to the worker in that sandbox, which has to post it when the session's work ends. `ant beta:worker run` does so, as does the `handleItem()` method of `EnvironmentWorker`, so the containers needed no change.

*Follow-up.* An audit of the team's other pollers applied the same rule in each language:

- Python: `auto_stop=False` (the default is `True`).
- Go: `AutoStop` set to `param.NewOpt(false)`.

The audit also covered the other case that calls for turning the option off. One Python service called `handle_item()` (Go: `HandleItem()`) directly inside its loop. That method posts the stop itself, so this service received `auto_stop=False` too.